Someone reading a review comment on a pull request needs a way to find the precise lines under discussion. A direct GitHub link that contains the full SHA hash and a range of line numbers provides that navigation. Links of this form are included in the comments posted by the Code Review plugin, an automated pull request reviewer listed in the claude.com marketplace.